A Go function that takes a variadic parameter can end up writing into its caller's slice when it adds elements directly to that parameter. Hand-written code in the Anthropic SDK for Go avoids the problem by using `slices.Concat` or by creating a new slice. The pattern that reviewers report as Important is `append` applied to the variadic parameter, as listed in the anthropic-sdk-go repository's `REVIEW.md`.